Three header values are open to a Messages API request that connects Claude to remote Model Context Protocol (MCP) servers, but only on two platforms. Any one of `mcp-client-2025-11-20`, `mcp-client-2026-09-15` or `mcp-client-2026-11-21` meets the beta header requirement there. The feature is the MCP connector, and on both platforms it has beta status, covers all models, and is also available in Managed Agents. The platforms with this full set are Claude Models on Google Cloud (Anthropic managed) and the Claude API.